**Is `write:members` enough to change roles in Claude Enterprise? I assumed one write scope handled every role change.**

It depends on the target role. The Admin API's `POST /v1/organizations/users/{user_id}` sets a Claude Enterprise member's role to either `user` or `managed`. Setting `user`, the standard member role, needs `write:members`. Setting `managed` needs `write:members` plus `write:rbac_groups`, because a managed member's permissions come from the custom roles attached to their groups.

This Python SDK call therefore needs an Enterprise Admin API key holding both scopes:

```python
import anthropic

client = anthropic.Anthropic()

user = client.organization.users.update("user_01AbCdEfGhIjKlMnOpQrSt", role="managed")

print(f"role: {user.role}")
```

Administrative roles can't be assigned or changed here, and updates return 400 if your identity provider manages roles.